Leaving `mount_path` off a `github_repository` resource is valid in Claude Managed Agents (beta), because the field is optional. The repo is then cloned to `/workspace/<repo-name>`. Setting the field names a different path for the clone. This TypeScript entry places the code at `/workspace/app` instead of the default `/workspace/repo`:

```ts
{
  type: 'github_repository',
  url: 'https://github.com/owner/repo',
  authorization_token: process.env.GITHUB_TOKEN,
  mount_path: '/workspace/app',
}
```